A support tool for a bicycle manufacturer shows footnotes under answers drawn from product manuals. Most replies display fine, but the footnote loop sometimes crashes with a null reference exception partway through an answer.

The cause is how the Anthropic C# SDK represents a response block with nothing to cite. Citations, the pointers from Claude's answer back to supplied documents, appear in `TextBlock.Citations`. That property is null, rather than an empty list, whenever the block cites nothing. A `foreach` directly over it fails on such a block, so the loop needs a guard. Falling back to an empty collection with `?? []` does the job:

```csharp
foreach (var block in response.Content)
{
    if (!block.TryPickText(out var text)) continue;
    Console.WriteLine(text.Text);

    foreach (var citation in text.Citations ?? [])
    {
        if (citation.Value is CitationCharLocation c)
            Console.WriteLine(c.CitedText);
    }
}
```

Here `response` comes from `client.Messages.Create`. Uncited blocks print their text and skip the inner loop.